**Q: I'm embedding Claude Code in our own host application through the SDK. Can the host inject policy, including allow rules, that counts as managed?**

Yes. A host that embeds Claude Code can supply additional managed policy through the SDK `managedSettings` option. Managed policy is the tier that ranks above user and project settings, and what the host supplies can include permission allow rules.

The administrator can close off that part. If the admin sets the `allowManaged*Only` locks, the host can't contribute permission allow rules through `managedSettings`. Check whether your organization's administrator has set those locks before you design the host around its own allow rules.